An advisor asks for a review of a retired surgeon's private-fund holdings, sure the client bought into two funds, and the platform search comes back empty. She wonders whether she will get a placeholder table anyway.

In the alts-brief skill of Anthropic's Claude for Financial Advisors plugin, she will not. When a read (a data pull from a connected platform) returns `NOTHING FOUND`, the skill tells Claude to leave the position table unbuilt and never to assemble an illustrative one in its place. Claude is to write "no alts positions found for [client] in [platform]" and to name what the read searched. Seeing the search terms lets the advisor judge whether the client truly has no alternative investments on that platform or whether the search itself went wrong. The skill treats the empty result as an answer, not as a gap to fill.